Yuki freelances for two clients and has a separate account for each. In VS Code she opens yesterday's conversation, started under the first account, while signed in to the second. The Claude Code panel won't continue it. She has telemetry switched off on this laptop.

This is intended behavior. Claude Code 2.1.359 (January 5, 2027) changed the VS Code panel so that, with telemetry or feature flags off, it refuses to continue another account's session. Her setup meets the condition through telemetry alone, since either one being off is enough.

Yuki was about to paste the old messages into a fresh chat by hand. The `/fork` command spares her that work:

```
/fork
```

It continues the session in a copy, so she carries on with the work there under the account that she is signed in to.